**Tuning prompt wording after model and effort are settled**

Suppose a latency search on a Claude API app has already chosen the model and the `effort` level, and what remains is to see whether edits to the prompt text help. Those edits can be tried one per round against the fixed eval, with each round's results written to disk so the history outlasts the session. The tool for both needs, prompt climbing and saved state, is the ordinary eval hill-climb loop, which stays useful alongside the latency search.